Priya leads paid media at a mid-sized agency, and a client has asked who its next campaign should be aimed at. She already works in Claude most of the day and would like to look through possible audiences there, alongside her other planning work.

The Claude marketplace lists a plugin for this job: D&B Digital Audiences, from Dun & Bradstreet. Its tagline is "Discover the Right Audiences Faster." Dun & Bradstreet describes the plugin as a way for marketers and media teams to discover and explore audience segments directly within Claude. That description matches Priya's case, since she is on a media team and wants the exploring to happen inside Claude. The plugin's page is at https://claude.com/marketplace/plugins/d-b-digital-audiences, and it carries an "Add to Claude" link.